**Posting `user.message` with the common `HEADERS` array**

`user.message` gives a task to an existing Claude Managed Agents session. In cURL it is posted to the session's events endpoint. `HEADERS` is a bash array of the common request headers, among them the API version `anthropic-version: 2026-10-21` and the beta header `anthropic-beta: managed-agents-2026-04-01`.

```bash
HEADERS=(
  -H "Content-Type: application/json"
  -H "x-api-key: $ANTHROPIC_API_KEY"
  -H "anthropic-version: 2026-10-21"
  -H "anthropic-beta: managed-agents-2026-04-01"
)

curl -X POST https://api.anthropic.com/v1/sessions/$SESSION_ID/events \
  "${HEADERS[@]}" \
  -d '{"events": [{"type": "user.message", "content": [{"type": "text", "text": "Review the auth module for security issues"}]}]}'
```